A university lab technician, Ben, builds one disk image with every app already configured and clones it onto twenty workstations. On each clone, the AI app reports that it can't read its key.

Claude Desktop on third-party (3P) encrypts a saved API key with the secure storage of the OS user account that saved it, and Ben's data moved without that storage. Each user has to enter the key again in the in-app configuration window and then restart the app.

The same fix applies whenever the application-data directory is copied or restored to another device or another OS user account without its secure storage, for example by a setup script, disk image, or profile template. On Windows it also applies when a profile is rebuilt, roams without the user's DPAPI keys (the Windows secure storage), or belongs to a local account whose password an administrator reset.